An `external_key.failed` event from Claude Platform organization webhooks (beta) is a JSON object with `type`, `id`, `created_at` and `data`. Inside `data`, the `id` field holds the ID of the customer-managed encryption key and starts with `ekey_`:

```json
{
  "type": "event",
  "id": "whe_8c1d5e2a9f4b7036d1e8a5c2f9b40d73",
  "created_at": "2026-11-20T09:14:07.482913Z",
  "data": {
    "type": "external_key.failed",
    "id": "ekey_011CZkZFr7KpXc4nMgSvQh3w",
    "organization_id": "org_011CZkZBj9RsYd3wNcHvKq6t"
  }
}
```

No workspace appears in the payload. Several workspaces can use one key, so the event identifies the key and the organization only.